`customer-bucket-setup-gcs.tf`, the Terraform file for Google Cloud customer-owned storage in Enterprise Frontier Safeguards (beta), has one acceptable plan on its first apply:

```
Plan: 42 to add, 0 to change, 0 to destroy.
```

Type `yes` at `Enter a value:` only when you see that line. For any other plan, type `no`, download the file from the Claude Console again over the old copy, and repeat `terraform init` and `terraform apply`. Contact your Anthropic account team if the plan continues to differ.